**Separating organization Plugins from members' personal Plugins**

The Claude API's Plugin listing covers both the organization's marketplaces and members' personal marketplaces, and a Claude Enterprise organization (without HIPAA readiness enabled) can ask for just one side. This request returns only Plugins in personal plugin marketplaces:

```bash
curl 'https://api.anthropic.com/v1/organizations/plugins?owner_type=user' \
    -H 'anthropic-version: 2026-10-21' \
    -H "Authorization: Bearer $ANTHROPIC_API_KEY"
```

Replacing `user` with `organization` selects Plugins in the organization's plugin marketplaces. Both values belong to `owner_type`, a query parameter of List Plugins (`GET /v1/organizations/plugins`).